**Q: What should disposal look like for `ZoomSDKInterop` in the C# Zoom Video SDK samples?**

The Zoom plugin's "UI Integration Guide for Zoom Video SDK Windows" (Anthropic's knowledge-work-plugins repository) recommends implementing `IDisposable` with a `_disposed` flag. The finalizer calls `Dispose(false)`; the public `Dispose()` calls `Dispose(true)` and `GC.SuppressFinalize(this)`. `Cleanup()` runs only when `disposing` is true and the object hasn't already been disposed.

```csharp
public class ZoomSDKInterop : IDisposable
{
    private bool _disposed = false;
    
    ~ZoomSDKInterop()
    {
        Dispose(false);
    }
    
    public void Dispose()
    {
        Dispose(true);
        GC.SuppressFinalize(this);
    }
    
    protected virtual void Dispose(bool disposing)
    {
        if (!_disposed)
        {
            if (disposing)
            {
                Cleanup();
            }
            _disposed = true;
        }
    }
}
```